**`allowed_domains` and its neighbors in Java, PHP, C# and Go**

`allowed_domains` and the other settings of the `web_search` and `web_fetch` entries in Claude Managed Agents (beta header `managed-agents-2026-04-01`) change spelling in some SDK languages:

| Setting | Java, PHP | C#, Go |
| --- | --- | --- |
| `allowed_domains` | `allowedDomains` | `AllowedDomains` |
| `blocked_domains` | `blockedDomains` | `BlockedDomains` |
| `max_content_tokens` | `maxContentTokens` | `MaxContentTokens` |
| `user_location` | `userLocation` | `UserLocation` |
| `permission_policy` | `permissionPolicy` | `PermissionPolicy` |